**Measuring further savings once model and effort are settled**

Choosing the best model and effort level leaves open how much more can be saved, and whether those savings hurt quality. Answering that takes a rerun of the same eval with other cost levers added, recording cost and pass rate each time. The Claude Cookbook notebook "Cost Optimization on the Claude API," published August 9, 2026, does this with four groups of levers (prompt caching, input token management, agent-loop efficiency and output token management). It applies them to its Pareto-optimal or "frontier" configuration, "sonnet · medium · cached."